# Reference card: beta status of Claude API tool features released in early 2025

A beta header is a value sent with a request to opt in to a beta feature. This card records how several tool-related features were released between February and June 2025.

| Feature | Released | Beta header at release |
|---|---|---|
| `computer_20250124` | February 24, 2025 | `computer-use-2025-01-24` |
| `bash_20250124` | February 24, 2025 | None required |
| `text_editor_20250124` | February 24, 2025 | None required |
| Interleaved thinking | May 22, 2025 | `interleaved-thinking-2025-05-14` |
| Fine-grained tool streaming | June 11, 2025 | `fine-grained-tool-streaming-2025-05-14` |

The date inside a header is not the launch date. Both thinking and streaming headers end in `2025-05-14`, although one feature launched in late May and the other in June. Copy the strings exactly.

The two features with matching suffixes do different jobs. Interleaved thinking enables Claude to think in between tool calls. Fine-grained tool streaming concerns delivery: tool use parameters are streamed with neither buffering nor JSON validation.

The three February tools separated the bash and text editor tools from the computer use system prompt. Those two kept the functionality of their previous versions while becoming independent of computer use. The updated computer use tool gained command options including `hold_key`, `left_mouse_down`, `left_mouse_up`, `scroll`, `triple_click` and `wait`.

Another beta launch shared the May 22, 2025 date with interleaved thinking. The MCP connector lets a developer connect to remote MCP servers directly from the Messages API, which makes it the feature to consider when an integration depends on such a server.